Sockets, disk and process limits can all be exhausted when long test commands are run by many agents in parallel. Blocking those commands with deny rules may not suffice for a heavy test suite, which may additionally need resource isolation at the operating-system level, such as cgroups. The warning appears in the explanation of the test rules in the Claude Code Migration Kit, which suggests that users with a heavy suite consider it.